# Decision guide: should your Claude API application use citations?

Citations let Claude refer to particular parts of the documents you provide, so users see the exact origin of each piece of information in an answer. If your application has Claude answer from supplied documents, ask the following questions. A yes to any of them marks a case where citations are especially useful.

**Do users need to confirm accuracy?** A student reading an answer about how Earth's atmosphere formed can compare each claim with the passage behind it.

**Are the documents authoritative?** When the material is something users ought to be able to reference, citations direct them to the right place in it.

**Is transparency about origins critical to the product?** Citations show which material stands behind each statement.

**Will users want more than the single fact?** A citation gives them an entry point to the broader context.

## Two follow-up considerations

*File format.* Having no PDFs does not rule the feature out. Citations work with PDF documents and also with plain text, which is sent in a document block whose `source` has type `text` and media type `text/plain`.

*Interface work.* Much of the benefit arrives through the interface you build on the citation data. One pattern is an interactive marker that reveals the origin of a statement when a user hovers over it. With such elements, users can see that answers are grounded in actual material, verify them in the original document, and grasp the setting of each cited piece.